Claude Academy's example of checking a paper against its raw data in Claude.ai shows the kinds of error Claude caught. The manuscript stated n=12 per group, while the data held n=11 for the control group. An unpaired t-test had been used on before/after corticosterone measurements from the same mice, where a paired t-test was appropriate. Some p-values were imprecise, such as a reported p=0.004 against an actual p=0.0001. The methods description of unpaired tests was also inconsistent with the paired data.